Someone who wants Claude to help with online forms, and with what follows a form, can look at the Paperform plugin in the Claude marketplace. The listing describes five kinds of work: creating forms, collecting payments and bookings, getting documents signed, automating the next step after a response arrives, and analysing the responses. These are the listing's own claims about the plugin, which is found at claude.com/marketplace/plugins/paperform.